Some code in the Anthropic SDK for Java breaks a detekt lint rule on purpose and will keep doing so, for instance because of a reflection contract. Such a permanent exemption is best recorded where the reason remains beside the code, unlike the baseline, which is for violations to fix later. The anthropics/anthropic-sdk-java repository therefore handles these cases by annotating the declaration with the rule's ID:

```kotlin
@Suppress("RuleId")
```